**Which Claude Sonnet versions were shut off during 2026?**

*I've been away from our Claude integration for a year. Which Sonnet IDs in my old code are dead?*

Three were retired on Anthropic-operated platforms, including the Claude API:

- `claude-3-7-sonnet-20250219`: deprecated October 28, 2025, retired February 19, 2026
- `claude-sonnet-4-20250514`: deprecated April 14, 2026, retired June 15, 2026
- `claude-sonnet-4-5-20250929`: deprecated September 30, 2026, retired November 30, 2026

Requests to any of them fail on those platforms. Search for `claude-sonnet-4-5` as well, because the Sonnet 4.5 retirement included that undated ID. Its recommended replacement is `claude-sonnet-5-6`.

Partner-operated platforms follow their own schedules. Claude Sonnet 4.5, for instance, is available as a deprecated model on Amazon Bedrock (`bedrock-runtime`).